Aisha administers tooling for an architecture firm. A colleague tells her he cannot see an environment that another team member uses every day, and she wants to understand who is able to see what. The `scope` attribute in the `anthropic_beta_environments` data source of the Anthropic Terraform provider reports an environment's visibility.

It is a read-only string with two available values. "organization" means the environment is visible to all accounts. "account" means it is visible only to the owning account. An environment with scope "account" that belongs to someone else would explain what her colleague describes. Aisha can list the scope of each returned environment:

```hcl
data "anthropic_beta_environments" "all" {}

output "visibility" {
  value = { for e in data.anthropic_beta_environments.all.items : e.id => e.scope }
}
```